Stage-lighting cue sheets for a touring band are drafted by a small tool with its own HTTP layer. Its host issues a signed identity token, and the developer needs to know what to send Anthropic to receive Claude API access in return.

That trade is the Workload Identity Federation token exchange. It is a JSON body posted to `POST /v1/oauth/token`, using the `jwt-bearer` grant from RFC 7523, and four fields are mandatory:

```json
{
  "grant_type": "urn:ietf:params:oauth:grant-type:jwt-bearer",
  "assertion": "eyJhbGciOiJSUzI1NiIs...",
  "federation_rule_id": "fdrl_...",
  "organization_id": "<organization UUID>"
}
```

The `grant_type` value never varies. `assertion` carries the OIDC JWT that the identity provider issued, `federation_rule_id` names the rule to evaluate, and `organization_id` is the Anthropic organization's UUID. A rule enabled for all workspaces or for more than one also requires `workspace_id`. Applications built on the Anthropic SDK can skip this step, since the SDK builds the request from environment variables.